**Tracking session spend in the status line**

A dollar figure for the current session can sit in the Claude Code status line, the bar that shows a script's output. Treat that figure as an estimate rather than an invoice: it is calculated on the client using list prices (except when a `modelPricing` table is in effect) and may not match what you are billed. Running `/clear` begins a new session and brings it back to $0. The script finds the number in its stdin JSON under `cost.total_cost_usd`.

```json
{
  "cost": { "total_cost_usd": 0.01234 }
}
```